**Q: Package Tracking Watcher, Claude Agent SDK email agent demo: are all its alerts the same priority, and what's in the message?**

Priority depends on the package status. This TypeScript listener sends a "high" priority notification when the status is "delivered" and a "normal" one for every other status, including "out for delivery":

```typescript
const emoji = status === "delivered" ? "📦✅" : "📦";

await context.notify(
  `${emoji} Package ${status}${carrier ? ` via ${carrier}` : ""}: ${email.subject}`,
  {
    priority: status === "delivered" ? "high" : "normal"
  }
);
```

Here `status` comes from the email subject and `carrier` from the sender address. The message holds the status, the carrier when it is known, and the original subject, for example "📦 Package shipped via UPS: Your order has shipped".